Listing every Claude call that a school-bus routing product makes, a developer marks which ones depend on the team's workspace identifier. Most generate route summaries. A few concern the whole organization or user profiles, and she is unsure which column they belong in.

The product runs on Claude Models on Google Cloud (Anthropic managed), the Anthropic-operated Claude API reached through a Google Cloud project. Its workspace ID, a value starting with `wrkspc_` that is set in `ANTHROPIC_GOOGLE_CLOUD_WORKSPACE_ID`, is normally required: an SDK client raises an error when it has neither that ID nor a base URL. Two kinds of route don't need the workspace ID:

- Organization-level routes, whose paths start with `/v1/organizations/`.
- User profile routes, at `/v1/user_profiles`.

She can sort her list by path. For the organization-level entries she should also check availability, because most of the Admin API is not offered on this platform.